# The commercial-legal plugin across a contract's life

Claude for Legal, Anthropic's repository at anthropics/claude-for-legal, packages legal workflows as named agents grouped into practice-area plugins. The `commercial-legal` plugin follows a contract from intake through signature to renewal.

Intake starts with one command, `/commercial-legal:review`, which serves two agents. The Vendor Agreement Reviewer compares a vendor's master services agreement (MSA) with the team's playbook and writes a redline memo. The NDA Triager labels each inbound non-disclosure agreement GREEN, YELLOW or RED, so that a lawyer's desk receives only the hard ones.

Some issues need an approver. The Escalation Router, run with `/commercial-legal:escalation-flagger`, sends a contract issue to the right approver and drafts the ask. For an agreement that has been revised over time, the Amendment Tracer, run with `/commercial-legal:amendment-history`, follows how the contract changed across the base agreement and each amendment.

Three further agents are scheduled and have no slash command. Deal Debrief sweeps signed agreements every week for those with playbook deviations and prompts the attorney to log context while memory is still fresh. Playbook Monitor keeps watch on the deviation log and proposes an update to the playbook when a clause has drifted. Renewal Watcher scans the contract register for cancel-by dates and renewal deadlines.

The repository states that everything these plugins produce is a draft for attorney review and is not legal advice.